**What counts as a critical path for Claude Code on Windows, including odd spellings of a drive?**

Critical paths are the directories Claude Code protects from `rm` and `rmdir`. On Windows they include drive roots and the top-level directories under them, such as `C:\` and `C:\Windows`.

Claude Code v2.1.292 or later also recognizes three less obvious forms. Your home directory counts under its 8.3 short name, such as `C:\Users\LONGNA~1`. Spellings like `\\?\C:\` and `\\localhost\C$` are read as `C:\`. A path that identifies a volume by GUID rather than by drive letter counts too:

```bash
rm -rf '\\?\Volume{GUID}\work\build'
```

That last path doesn't reveal which drive it's on, so it could be a critical path.